`[verify]` and `[verify-pinpoint]` are tags for model-knowledge citations in the reg-gap-analysis skill of Anthropic's privacy-legal plugin (claude-for-legal repository). `[verify]` marks citations that are real but should be verified: specific implementing regulations, agency guidance, case holdings, thresholds, effective dates and newly enacted state statutes. `[verify-pinpoint]` marks pinpoint citations, meaning specific subsection letters, volume/page numbers, paragraph numbers and regulatory subpart references. The skill says pinpoints carry the highest fabrication risk and should always be verified against a primary source.